**Comparison: California and federal windows for answers and appeals in the legal-clinic plugin**

The legal-clinic plugin (Claude for Law School Clinics) in Anthropic's claude-for-legal repository keeps rough deadline ranges, called plausibility bands, for California and federal courts. They are approximate windows for checking a student's own date, not computed deadlines, and their citations are marked for verification unless a supervisor has replaced them.

| Filing | California band | Federal band |
|---|---|---|
| Answer | About 30 days after service for a complaint that is not an unlawful detainer (UD); CCP § 412.20 / § 430.40, to be confirmed | About 21 days after service, or 60 / 90 days if service is waived; FRCP 12(a), to be confirmed by service method |
| Motion filed in lieu of an answer | Demurrer or motion to dismiss: about 30 days after service; CCP § 430.40 | Rule 12 motion to dismiss: same window as the answer; FRCP 12(b) |
| Civil notice of appeal | About 60 days after notice of entry; CRC 8.104 | About 30 days after judgment entry under FRAP 4(a)(1)(A); 60 days if the US is a party under FRAP 4(a)(1)(B) |

CCP is California's Code of Civil Procedure and CRC its Rules of Court; FRCP and FRAP are the Federal Rules of Civil and Appellate Procedure.

In both systems the bands give a motion filed in place of an answer the same window as the answer. The appeal rows start from different events. The federal band counts from entry of judgment, while the California band counts from notice of entry and asks the student to confirm whether the trigger is notice served or notice mailed. California also has a separate row for small claims appeals: about 30 days after the clerk mails notice of entry, under CCP § 116.710, with limited de novo scope.